# Migration checklist: old habits replaced in Claude Code 2.1.6 to 2.1.19

Anyone updating team notes written before mid-January 2026 can check them against five changes in Claude Code.

| Old practice | Replacement | Version and date |
|---|---|---|
| @-mentioning an MCP server to enable or disable it | `/mcp enable <name>` | 2.1.6, January 13, 2026 |
| console.anthropic.com | platform.claude.com | 2.1.7, January 14, 2026 |
| npm installation | `claude install` | 2.1.15, January 21, 2026 |
| The earlier task system | The new task management system | 2.1.16, January 22, 2026 |
| `$ARGUMENTS.0` | `$ARGUMENTS[0]` | 2.1.19, January 23, 2026 |

**MCP servers.** The @-mention toggle was removed outright, and the slash command was given as the alternative.

**URLs.** The domain change applied to the OAuth and API Console URLs.

**Installation.** What 2.1.15 added was a deprecation notification for npm installations. It told users to run `claude install` or consult the setup documentation for more options.

**Tasks.** The new system brought capabilities such as dependency tracking. A day later, 2.1.19 added an environment variable that, set to `false`, kept the old system. It was offered as a temporary measure:

```bash
CLAUDE_CODE_ENABLE_TASKS=false claude
```

**Custom command arguments.** Indexed arguments moved from a dot to brackets. Alongside that change, 2.1.19 added a shorter way to reach individual arguments in custom commands: `$0`, `$1` and so on.